Each month, an operations lead named Kwame reviews who was invited as an administrator or billing contact. His script makes one request per role and then merges the two lists.

One request is enough. In the Claude API's beta organization API, List Invites (`GET /v1/organizations/invites`) offers the `roles[]` query parameter, which keeps invites whose `role` equals one of the supplied values. The parameter can be repeated, and the values are OR'ed together, so an invite matching any of them is returned. Kwame's company has a Console organization, where both `admin` and `billing` are valid:

```bash
curl -G https://api.anthropic.com/v1/organizations/invites \
    -d 'roles[]=admin' \
    -d 'roles[]=billing' \
    -H 'anthropic-version: 2026-10-21' \
    -H "Authorization: Bearer $ANTHROPIC_API_KEY"
```

The accepted values depend on the organization type. Console and API organizations use one set of role names and Claude Enterprise organizations use another, with only `user` common to both.